**Where the handshake's information went**

Kwame is updating a Model Context Protocol (MCP) client library. His old code sent the version and the client's details in an opening exchange. With that exchange removed, he needs to know where the details go.

In SEP-2575 ("Make MCP Stateless", created 2025-06-18), every request's `_meta` object carries fields that previously lived in the initialization handshake. The TypeScript shape is:

```ts
export interface RequestMetaObject extends MetaObject {
  progressToken?: ProgressToken;
  "io.modelcontextprotocol/protocolVersion": string;
  "io.modelcontextprotocol/clientInfo": Implementation;
  "io.modelcontextprotocol/clientCapabilities": ClientCapabilities;
  "io.modelcontextprotocol/logLevel"?: LoggingLevel;
}
```

Three fields are required: the protocol version, the client info identifying the software, and the capabilities for this request. The log level is optional, and the object keeps the optional `progressToken`. Kwame writes one helper that attaches the required fields to every outgoing request.

The SEP is Final and preserved as a historical record, so he verifies the shape against the current MCP specification.